An employee in the export department cannot dial a supplier abroad from her Zoom line, while a colleague in another office can. The administrator wants a tool that reads the dialing rules at each level to compare them.

The Classic OAuth Scopes reference in the Zoom plugin, in Anthropic's knowledge-work-plugins repository, lists those reads under `phone:read:admin`, the scope (named permission) described as "View all users' phone information". Outbound calling countries and regions can be read at four levels: account, site, common area and user, with names such as Get site level outbound calling countries and regions. Exception rules are listed at the same four levels, for example List user level outbound calling exception rules. The scope also includes Get account policy details, Get group policy details and Get user policy details. His tool can request that scope and show the account, site and user results together.